Auto mode became the default starting mode for one group of organizations' terminal and VS Code sessions in Claude Code 2.1.326, with `disableAutoMode` as the way to turn it off. Their auto mode actions are now also checked by the server-side classifier, matching other organizations, when the connection is a direct Anthropic API connection. The organizations affected are those with the Claude Code + Cowork HIPAA configuration.